**Reply to a developer: why the delivery instructions vanish from some orders**

Hi Tomasz,

You wrote that your order parser calls Claude Opus 5 through the Claude API with structured outputs (the feature that makes Claude's JSON follow a schema you supply), and that some results lack `instructions` although the email clearly has them. Your schema explains it:

```json
{
  "type": "object",
  "properties": {
    "instructions": { "type": "string" },
    "order_id": { "type": "string" },
    "address": { "type": "string" }
  },
  "required": ["order_id", "address"],
  "additionalProperties": false
}
```

Claude 5.5 and earlier models, Claude Opus 5 among them, write properties in the order the schema lists them, required or not. They can skip an optional property and can't return to it once a later one is written. An output that opens with `order_id` has therefore lost `instructions`. You saw no failure because the request still succeeds in that case.

You have two fixes. If `instructions` stays optional, list it after `order_id` and `address`. To avoid losing the value, add all three names to `required` and let the field be `null` when an email has no instructions:

```json
"instructions": { "type": ["string", "null"] }
```

The second fix has a price. A type array, like `anyOf`, is a union type, and these models allow 16 union-type parameters across all strict schemas in one request. Union types are especially expensive because they create exponential cost when the schema is compiled into a grammar. Optional parameters aren't free either: each roughly doubles a portion of the grammar's state space, and a request may have 24. One nullable field leaves you far below the limit of 16.

Regards,
Ines